Unit tests are blocking a release at a karaoke playlist app. The new importer handles records of Anthropic staff viewing Claude API content, and the engineer has no realistic fixture to feed it.

Those records are Access Transparency events, delivered as `anthropic_access` activities on the Compliance API Activity Feed. This sample describes a safety review of one message:

```json
{
  "id": "activity_013b013744txqZtFHLUaRqLr",
  "type": "anthropic_access",
  "created_at": "2026-06-08T17:12:09.812446Z",
  "accessed_at": "2026-06-08T17:12:06.478035Z",
  "organization_id": "org_0910d9133038914eta7i3vt",
  "actor": { "type": "anthropic_actor", "email_address": null },
  "resource_details": { "type": "message", "id": "msg_1234ABCD" },
  "accessor_department": "Safeguards",
  "reason_code": "safety_review",
  "organization_uuid": "5b236db4-3fb4-4bf3-a560-b5e266038a15",
  "transparency_log_leaf_index": 41
}
```

What the sample leaves out is as useful for testing as what it contains. It has no `resource_details.parent`, `workspace_id`, `workspace_uuid` or `user_profile_id`, so an importer that passes on this fixture already tolerates those four keys being missing. The value `41` is the event's position in the organization's transparency log, which is in beta.